The bolna connector for Claude depends on a Bolna account; having one is a stated requirement. Users connect by signing in with that account via OAuth. Bolna itself is a voice AI platform for building and running phone-calling agents, and the connector lets Claude manage those agents and review their call history and transcripts once the user has signed in.